**Skill pull requests in Claude Tag start with a request**

Skill pull requests are not something Claude Tag opens unprompted. A user asks for one in the channel when something Claude learned should stick. For example, after a Datadog query works:

```text
@Claude that worked. Open a PR to the skills repo so the Datadog skill includes that query pattern.
```

Claude then opens the pull request against the skills repository, the git repository holding the organization's skills, for a person to review and merge.